**Q: I assumed next-steps would show its suggested prompts everywhere I work, not just on the command line. Shouldn't they follow me to other surfaces?**

They won't. The next-steps plugin in the anthropics/claude-plugins-community repository draws its suggestions only in the terminal. Its README states the limit directly: "Suggestions draw in the terminal. Other surfaces show nothing." In the terminal, you get up to three suggested prompts as buttons above the input box after a turn. On any other surface, seeing no suggestions from next-steps is the documented behavior of the plugin.